# Questions about roles for GitHub access in Claude Tag

**Who is allowed to link our GitHub organization to our Claude organization?**
One person who holds both roles: GitHub organization owner and Owner in the Claude organization. Holding just one of them isn't enough.

**I'm a Claude Owner but not a GitHub owner. What can I do?**
Ask someone who is. In **Organization settings > Git providers**, the **GitHub** section has a link, **Not the GitHub owner? Send instructions**. It opens a dialog where **Copy message** copies a ready-made request.

**Why can't I click Link on that page?**
A disabled **Link** button signals that you can't link the account yet, and its tooltip explains why, for instance that you don't own that GitHub organization. A **Needs permissions** status is a different situation: the Claude GitHub App installation has a pending request, and **Review permissions** sends you to github.com to approve it.

**After linking, who chooses the repositories Claude can use?**
Someone with the Owner role or the Claude Tag Admin permission in the Claude organization. They do it in Claude Tag admin settings, not in GitHub's settings.

**Can a channel manager add a repository?**
Yes, within two limits. The repository can go only to the manager's own channel, and the manager's GitHub account must be an admin of that repository.

**How is a repository added from a channel's own page?**
From the **Channels** tab, open the channel's page (a workspace's page works the same way). In **Claude's access**, click **Add** and select **Repository**. On the **Repositories** tab, pick the one you want and click **Add**.